**Q: My understanding is that Claude subscriptions and the API are totally separate, so a Team plan gives you nothing toward API usage. Correct?**

That isn't accurate. The Claude Team plan includes monthly credits for the Claude API. Team is one of three plans that come with these monthly API credits; the other two are Claude Max and Claude Ultra. On Team, the benefit is among the features of Standard seats, and Premium seats include everything Standard seats do. Keep these distinct from usage credits, which a Team organization prepays for so that members can continue with Claude, Cowork and Claude Code after reaching their included limits.